Version 1.57.0 of `opentelemetry-api` is the minimum for tracing with the Anthropic Java SDK. Another dependency in the project can set the library below that version. When it does, the SDK doesn't send spans to the registered tracer provider (the OpenTelemetry object that creates spans), or it doesn't send trace context to the Claude API. Upgrading `opentelemetry-api` to 1.57.0 or later resolves both problems.